**I like typing `/review` in Claude Code because it's shorter, but am I giving up options by not using `/code-review`?**

You lose nothing. `/review` is an alias of `/code-review` and accepts the identical effort levels and flags. The six effort levels are `low`, `medium`, `high`, `xhigh`, `max`, and `ultra`. The flags are `--fix`, `--comment`, `--include-nits`, `--include-pre-existing`, and `--max-findings`, which takes a number, `all`, or `default`.

The effort level comes first, then flags, then an optional PR number, branch, or path. For example, this reviews the current diff at high effort and applies the findings:

```
/review high --fix
```